"Measure twice, cut once: Closing the gap between AI intent and execution" is a session at Code w/ Claude 2026. Its subject matter has two parts: agent orchestration, and team-wide collaborative planning that feeds into Claude Code. The planning in question involves the whole team, and Claude Code is the tool that receives what the planning produces.